**A teammate found a ready-made request hook for the self-hosted Agent Proxy online. Is there much risk in dropping it in? It also writes full requests to a debug log.**

There's real risk, so install only a hook you trust. The request hook, the executable named `request`, sees each session's `Authorization` header and its request bodies. It runs as the proxy's account and can read the self-hosted Agent Proxy's own files, including the proxy's key.

The debug log is a problem too. A hook must not log or store the `Authorization` values, the bodies, or the proxy's files. A hook that writes full requests to a log does exactly that, so remove the logging before you install it.